**Where per-case grading material is stored**

Each way of grading a Claude-powered app needs different reference material for a test case. Code that checks a classification label needs the literal correct value. A judge model comparing two candidate outputs needs the baseline's response, and a judge scoring a single output may need rubric text written for that case. All three go in the same slot beside the input, a field called `expected`, which most eval cases have. Pick the grading method first and let the field's shape follow from it, rather than choosing a grader to suit the field.